**Seven models versus seventeen**

Seven models is the smallest selection among the platforms that let Claude summarize history while new turns keep coming. Claude Haiku 5.5, Sonnet 5, Sonnet 5.5, Sonnet 5.6, Opus 4.8, Opus 5 and Opus 5.5 fill it, compared with seventeen on Microsoft Foundry hosted on Anthropic. Claude Opus 5.6, Opus 4.7, Opus 4.6 and Sonnet 4.6 are among those left off. The short list is for the background compaction beta on Microsoft Foundry (hosted on Azure).